**My hand-written loop for the Claude Messages API exits whenever `stop_reason` isn't `tool_use`. Is that the correct condition?**

It's too narrow. A manual agentic loop should keep going while `stop_reason` is `tool_use` or `pause_turn`, and also on `compaction` if you set `pause_after_compaction`. Continuing and executing tools are separate decisions, though: run your tools only when the value is `tool_use`.

`pause_turn` appears when the API's server-side sampling loop for server-side tools, such as code execution or web search, hits its iteration limit. You resume by appending the response unchanged as an assistant message and sending another request, with a cap on resumes. Async tools add an exception: their loop also continues past `end_turn` while a call is running.